On the diagnostics screen of a warehouse inventory app, Ingrid shows which release of each dependency is running. For Anthropic's TypeScript SDK she has been typing the version number into a constant by hand, and twice it went stale after an upgrade. She would prefer to import the package's own manifest file and read the number from there.

That became supported in version 1.2.0 of the google-cloud-sdk package in Anthropic's TypeScript SDK (repository anthropics/anthropic-sdk-typescript). Released on 2026-12-09, it added support for importing `package.json` from each package. With 1.2.0 installed, Ingrid can import the package's `package.json` and retire her hand-kept constant.

If her app is still on 1.1.0, which was released on 2026-10-22 and added API support for message threads, it predates this change. She needs to upgrade to 1.2.0 before relying on the import.